**I get `Sandbox unavailable: bwrap cannot create unprivileged user namespaces` when starting Claude Science on Linux. I assume I need to reinstall bubblewrap?**

The cause lies elsewhere. When `claude-science serve` stops with that message, the kernel or an AppArmor profile is blocking the sandbox of the Claude Science desktop app from creating user namespaces. Read the rest of the message: it names the settings to check on Ubuntu, Debian and other distributions. Changing those settings takes administrator (`sudo`) access, so you'll need someone with that access if you don't have it yourself.

This concerns the old standalone app, which has closed; access ended on December 16, 2026 (January 8, 2027 for Enterprise), and Claude Science is now in Claude.